Output tokens ÷ output speed is the generation term in the approximate wall-clock time of a Claude API task. The numerator counts the tokens the model produces, and the denominator is the rate at which they arrive, in tokens per second. A smaller numerator (fewer output tokens) or a larger denominator (faster output) reduces the term. The token count includes thinking, and that holds whether or not the thinking is displayed, so a count of visible text alone can understate it.